Record every user message and every Claude reply on your own side, even when the server appears to be remembering them. The reason is delayed feedback: if the Claude Messages API did not store turn seven, the response to turn seven does not say so, and you find out when turn eight tries to continue. At that point only your copy lets you resend the whole conversation and start afresh, so that replay logic belongs in the first version of the code. This is the ownership rule for message threads, a beta feature that is not durable storage.